`onMeetingStatusChanged(MeetingStatus status, int iResult)` is the `IMeetingServiceEvent` callback that reports meeting state in the Zoom Windows Meeting SDK. The example in the Zoom plugin for Claude (`anthropics/knowledge-work-plugins`) switches on seven statuses: `MEETING_STATUS_IDLE`, `MEETING_STATUS_CONNECTING`, `MEETING_STATUS_WAITINGFORHOST`, `MEETING_STATUS_INMEETING`, `MEETING_STATUS_DISCONNECTING`, `MEETING_STATUS_ENDED` and `MEETING_STATUS_FAILED`. In the failure case it prints `iResult` as the error code:

```cpp
case MEETING_STATUS_FAILED:
    std::cerr << "[MEETING] FAILED - Error: " << iResult << std::endl;
    break;
```